**Q: I assumed the `ant` CLI was hardwired to one Claude API address. I need my commands to hit another host. Am I stuck?**

The host is configurable, and you have two ways to change it. Set the `ANTHROPIC_BASE_URL` environment variable, or pass the `--base-url` flag on the command.

With the address held in your own shell variable `MY_HOST`:

```bash
export ANTHROPIC_BASE_URL="$MY_HOST"
ant models list

# Or as a flag:
ant models list --base-url "$MY_HOST"
```

One condition matters if you use named profiles. In the latest version of `ant`, API requests made with `--profile` ignore `ANTHROPIC_BASE_URL` unless you pipe a key or token to the command, so use `--base-url` in that case.